**Tests in the anthropic-sdk-rust repository**

In anthropic-sdk-rust, the repository of the Anthropic SDK for Rust, generated code is tested by generated tests, so a test of it is added in the generator. Hand-written tests are for hand-written code. A test of what goes on the wire starts a scripted server from `tests/support` and asserts on the request that it got. A test that must also run without reqwest uses `transport::mock`: `MockHttpClient` for the answers and `InstantSleep` for the waits.